**Q: Weird one. I uploaded a file to Claude Platform from my desktop, and now on my laptop the `ant` CLI acts as if it never existed. Did the platform drop it?**

Check your workspace before assuming that. When a file, agent or session that you created seems to vanish, the usual cause is a login token scoped to a different workspace than the one that created it. A token from `ant auth login` is bound to at most one workspace, and the Claude API shows only that workspace's resources.

Run this on both machines and compare the active workspace:

```sh
ant auth status
```

If they differ, log in on the laptop with a profile bound to the workspace that owns the file:

```sh
ant auth login --profile desktop-ws --workspace-id wrkspc_01...
```